Freshness and authority are the two factors behind the confidence scoring that accompanies an answer drawn from a company's connected tools, and that answer also comes with attribution to its sources. These features belong to Enterprise Search, the Claude marketplace plugin in which Claude merges results from tools such as chat, email and wikis into one response, as its listing describes.